# Questions About How MCP Extensions Mature

Extensions to the Model Context Protocol (MCP) are optional additions that move through the Experimental, Beta and Stable stages. In the answers below, a SEP is a proposal in the MCP project.

**How does an extension begin?**
It begins as Experimental, either because an Extension Maintainer adds it or because any Maintainer creates a repository with the `experimental-ext-` prefix. Anything about it can change at any time with no notice, and the design may vanish entirely, so implementers have no guarantees.

**Can it jump from Experimental past Beta?**
Normally it can't, since Beta is required. The one exception is a waiver from the Core Maintainers, given by a recorded vote.

**What follows Beta?**
The extension either becomes Stable or joins the core specification. Promotion to core takes a Standards Track SEP.

**What does Stable require, and what does it promise?**
Entry takes a second Extensions Track SEP. From then on, protocol changes arrive only together with a new core protocol revision, which fixes the behavior within each revision.

**Is Stable the end of the road?**
It need not be. A Stable extension can still be promoted into the core specification later.

**How can I tell which way a Beta extension is heading?**
Each Beta extension is to state an intended destination, Stable or Core, and the choice can be revised while Beta lasts. Some haven't declared one so far. Skills over MCP, in `modelcontextprotocol/ext-skills`, is an example. It lets clients discover and read Agent Skills from MCP servers, finding workflow instructions and reading supporting files through MCP resources. It is in Beta, and its destination is not yet stated.